A graduate student had Claude Code edit her simulation code, then asked a follow-up question that Claude answered without touching any files. Only now does she want to look over the earlier changes, and she fears the question wiped them from her review tool.

With Replay Theater, a Claude Code mod from the anthropics/claude-code-playground repository, they are still there. A replay stays available until the next turn that edits files, and a turn with no edits keeps the previous replay. She can type `/replay` and step through the earlier diffs.

She should review them before asking for another change to her files, because that turn ends the availability of the old replay. The replay is also kept in memory for the current session only, so it is lost when Claude Code restarts or when the plugin reloads.